To check where Claude Code is signed in with your Claude account, and to end those sign-ins, look where your other sessions are shown. This applies to people who authenticated into Claude Code using a Claude account. Their Claude Code sign-ins appear alongside the rest in Settings > Account; if they are missing from that page, the fallback is Settings > Claude Code.